Only one contact is named for getting the HIPAA configuration onto an Azure subscription that calls Claude through Microsoft Foundry: your Anthropic account team. This differs from retention questions and legacy zero data retention (Legacy ZDR) requests, which may also go to a Microsoft seller. To learn what is required and which features are covered, go to trust.anthropic.com/resources and open the HIPAA Implementation Guide.